For a reminder assistant to check the time, add durations to dates and set reminders, Claude has to be told that each of those tools is available. A Claude API application does that by passing every tool's schema in a single request. The Python below comes from the conversation loop `run_conversation` in the Claude Academy course "Building with the Claude API", where `chat` is a helper defined by the course:

```python
response = chat(messages, tools=[
    get_current_datetime_schema,
    add_duration_to_datetime_schema,
    set_reminder_schema
])
```

The place where the three schemas meet is the tools list, given here as the `tools` argument.